Noor once lost a local config file and some half-finished notes when Claude Code cleaned up a worktree. The files were ignored by git, so no commit held them. Since then she has copied such files elsewhere before ending a session, and she wants to know whether the cause was fixed.

Claude Code 2.1.143, released May 15, 2026, changed the cleanup behavior behind this kind of loss. Earlier, when `git worktree remove` failed, worktree cleanup fell back to `rm -rf`. From 2.1.143 it no longer made that fallback, which prevented gitignored or in-progress files from being lost that way.

The change concerns the case where `git worktree remove` fails. To confirm that her installation includes it, Noor runs:

```bash
claude --version
```

If the number is below 2.1.143, she should update.